Anything that one person can forward to another, like a token in a URL or a code issued by a chatbot or app, is unfit for telling a page who that chatbot's or app's user is, so such a page must not begin sign-ins. Nor should they begin where the callback has no path to the originating device; a chatbot is one example. An app awaiting the result must also refuse a pasted callback URL or code. These limits on Sign in with Claude (beta) apply whether the app starts the flow itself or opens your login page.